**Q: My MCP client already does normal MCP authorization. Doesn't that mean it covers client credentials and enterprise auth too?**

Not automatically. In the Model Context Protocol (MCP), those two are auth extensions, and support for them is tracked separately from the core authorization features. OAuth Client Credentials (`io.modelcontextprotocol/oauth-client-credentials`) provides machine-to-machine auth without interactive user login. Enterprise-Managed Authorization (`io.modelcontextprotocol/enterprise-managed-authorization`) provides centralized access control through an enterprise identity provider (IdP). Like all MCP extensions, they are opt-in and are used only when both client and server declare support. For the latest implementation status, check each extension's specification and the `ext-auth` repository at github.com/modelcontextprotocol/ext-auth.